**I assumed a gateway that works for one Claude model works for all of them. Are any Claude Desktop on 3P gateway requirements tied to particular models?**

Three of them are, so testing an LLM gateway with one model doesn't clear it for the rest. For Claude Desktop on 3P (third-party), the gateway must do all of the following:

- **Accept the 1M context header value.** This affects models that you mark as supporting 1M tokens.
- **Accept the per-turn control header value.** This affects messages on newer models, such as Claude Sonnet 5.5.
- **Forward request content unchanged.** This affects models with preserved thinking, where the provider ties each thinking block to the `system`, `tools` and `messages` content that came before it and can reject a request if that content has changed.